A security-training platform configured the Claude API to hand declined questions to a second model automatically. Most were rescued, but a few still came back declined with no second attempt, and the developer suspected a broken setup.

The feature in use is server-side fallback, which retries a refused request on another model. Among the ways a request can be declined, just one triggers fallback: a safety classifier's decline, which shows up as a 200 response with `stop_reason: "refusal"`. Ordinary text in which Claude says no, and error responses, don't set it off.

Even a classifier's refusal isn't always retried. Server-side fallback skips refusals whose category is an excluded one, which can explain the unrescued requests. The platform therefore still needs to check `stop_reason` on requests that set `fallbacks`, and the `category` in `stop_details` is the field its code can use to sort what remains.